**Woodstitch: human listening tests for synthetic speech**

Woodstitch — Human TTS & Voice AI Evals is a plugin listed in the Claude marketplace on claude.com. TTS stands for text-to-speech. The plugin lets a user put text-to-speech audio in front of paid human listeners, who judge it blind.

Four kinds of evaluation are on offer:

1. Pairwise preference
2. MOS (mean opinion score)
3. CMOS (comparative mean opinion score)
4. Human-vs-AI detection

The results come with confidence intervals.

The plugin has two parts. One is the set of Woodstitch MCP tools, where MCP is the Model Context Protocol. The other is a skill that knows when a listening test is called for and how to run one.

Several of those tools do more than read information. According to the plugin's marketplace listing, some of them act on the user's account, and it names four: `create_eval`, `start_eval`, `cancel_eval` and `delete_file`. The listing also sets a boundary on what the tools can do. It states: "No tool sends messages, publishes, or changes access."